A fleet-dispatch console shows operators a transcript of what its Claude-based agent did. The renderer picks the first block of each assistant turn and drops the rest, so a turn in which the agent reasoned, checked traffic and reasoned again appears cut short.

On the Claude API, one assistant conversation turn might include multiple content blocks, for example when tools are used. It might also include multiple `thinking` blocks, for example with interleaved thinking. The renderer should loop over every block in a turn.

The distinction between turns and blocks also matters for context editing, a beta feature enabled with the header `context-management-2025-06-27`. Its `clear_thinking_20251015` strategy manages `thinking` blocks from earlier assistant turns, and any one of those turns can hold several. A developer estimating how much space earlier thinking occupies should not assume one block per turn.